Priya maintains a small web app and has noticed that some chores around Claude Code happen only when she remembers to ask for them. She wants certain commands to fire at fixed moments in a session, without depending on her memory or on what Claude decides to do that day.

Hooks in Claude Code are built for this. A hook is a command that runs at a specific point in Claude Code's lifecycle, for example before a tool call, after a tool call completes, or when Claude finishes responding. Hooks are deterministic, meaning that they always run when their event occurs.

To set one up, Priya edits `settings.json`, picks the event that matches the moment she cares about, optionally adds a matcher that limits the hook to certain tools, and supplies the command to run.